**The usage fields show a break but no position**

A chat application on the Claude API sees `cache_read_input_tokens` drop to zero, which shows that the cached prefix broke without showing where. Prompt caching matches on an exact prefix, so each request in a growing conversation should equal the previous prompt plus the newly appended turn. Anything else that differs is suspect. Capture full request bodies across consecutive calls, strip out `cache_control`, and diff each neighboring pair while ignoring the new turn at the end. The earliest divergence in the shared region is the invalidator, and this technique is payload diffing.